A ferry company's developer has three complaints about the agent that edits sailing schedules: it acts before dialogs open, it once tried a click off the screen, and nobody can reconstruct failed runs. The application executes every call of Claude's computer use tool, so each fix belongs in that code.

Add a short delay after actions, because some applications need time to respond. Check that a requested action is safe and valid before running it. Log each action's type, parameters and result for troubleshooting. In Python:

```python
import logging
import time

display_width, display_height = 1024, 768

def click_and_wait(x, y, wait_time=0.5):
    click_at(x, y)
    time.sleep(wait_time)

def validate_action(action_type, params):
    if action_type == "left_click" and "coordinate" in params:
        x, y = params["coordinate"]
        if not (0 <= x < display_width and 0 <= y < display_height):
            return False, "Coordinates out of bounds"
    return True, None

def log_action(action_type, params, result):
    logging.info(f"Action: {action_type}, Params: {params}, Result: {result}")
```